An operations lead at a marketing agency keeps an inventory of the tools that the team adds to Claude. A colleague has asked for a Google Ads plugin, and the inventory needs two entries filled in: what the plugin contains, and where the marketplace files it.

For Google Ads Optimizer, made by Automations.app, the Claude marketplace listing answers both. The plugin includes 10 skills, and the listing calls them instruction-only. Among them are `google-ads-audit`, `google-ads-action-plan`, `google-ads-budget-bidding`, `google-ads-conversion-qa`, `google-ads-creative-landing-pages` and `google-ads-experiments`.

As for filing, it appears under two categories, Marketing and APIs. The operations lead can therefore record it as a plugin of 10 instruction-only skills from Automations.app, categorized under Marketing and APIs, under the full listed name Google Ads Optimizer - Automations.app.